**Q: I saw a vidIQ entry in the Claude marketplace. What is it actually for?**

The vidIQ listing in the Claude marketplace is a connector, meaning an add-on that gives Claude a set of outside tools to call. Its tagline is "Research and create for YouTube, Instagram & TikTok." According to the listing, vidIQ gives Claude access to creator intelligence and content workflows across those three platforms. The two halves of the tagline match the two kinds of work described: research into what is performing on YouTube, Instagram and TikTok, and creation tasks such as drafting titles and scripts. The listing has an "Add to Claude" button for adding it.